What has to be true before an Owner clicks **Create tunnel** in claude.ai? The organization is on the Enterprise plan, it is located in a supported region, and it has API key creation turned on, without which the tunnel's tokens can't be created. One more condition can't be met from inside the organization alone, because it comes from a request to the Anthropic account team. That condition is access to MCP tunnels, and an Owner creates the tunnel and its tokens only after the organization has it.